An architecture firm uploads floor-plan documents for Claude to work with. A developer adds a small inventory page and gives it read-only AWS permissions, assuming that the page can see which uploads exist but cannot pull down the documents themselves.

That assumption is wrong on Claude Platform on AWS. Four IAM actions under the `aws-external-anthropic` prefix govern files:

| Action | Routes |
| --- | --- |
| `CreateFile` | `POST /v1/files` |
| `GetFile` | `GET /v1/files/{id}`, `GET /v1/files/{id}/content` |
| `ListFiles` | `GET /v1/files` |
| `DeleteFile` | `DELETE /v1/files/{id}` |

`GetFile` spans both a file's metadata and its content, so a principal with read-only access is able to download the bytes. An inventory page that only needs the listing calls `GET /v1/files`, and `ListFiles` is the action for that route. The uploader needs `CreateFile`, and a cleanup job needs `DeleteFile`.